**Three resets, one request**

An outdated description, a leftover `team` metadata key and switched-off dynamic workflows can all be dealt with together on a Claude Managed Agents agent (beta). Each fix is a null value, `None` in Python, but the effects differ: the first empties a field, the second removes a key, and the third enables a feature because its default is on. All three fit in a single `client.beta.agents.update` call.

```python
client.beta.agents.update(
    agent.id,
    description=None,
    metadata={"team": None},
    multiagent={"type": "multiagent_20261001", "workflows": None},
)
```